**Allow creating new API keys in default workspace** is the narrower of two settings on the Claude Console's Security page: it controls only keys scoped to the default workspace. The broader one, **Allow creating new API keys**, controls the whole organization. An organization admin uses these settings to turn off key creation. If **Create key** is missing or disabled for you, an admin can change the key creation settings.